One agent at a textbook publisher is asked to check all ninety chapters of a chemistry series for outdated unit notation and return a single list of fixes. The engineer has started writing a custom dispatcher to split the job among several agents and merge their answers.

Multiagent orchestration in Claude Managed Agents makes the dispatcher unnecessary. It lets the agent of a session hand work to other agents, either as subagents or in workflows, and also consult an advisor model. A job as wide as ninety chapters suits dynamic workflows, which are programs that an agent writes to run many agents in the background and combine their results. Here the session's agent writes the program, the background agents take the chapters, and their findings are combined into the one list.